**When dropping `code_execution` isn't an option**

Some workloads can't work without the feature that was just refused. Say a team inside a HIPAA-enabled organization builds a tool that depends on `code_execution` and has no need for HIPAA readiness. The Claude API answers its requests with a `400` stating that the requested features are not available for HIPAA-configured organizations. Removing the feature would break the tool, and because the tool doesn't require HIPAA readiness it doesn't have to stay. The team should run it in a separate organization.